# Briefing: Managed Agents in the commerce-agents repository

**What it is.** Managed Agents is one of three paths on which Anthropic's `commerce-agents` repository runs its shopping and merchant agents, beside the Messages API and the Claude Agent SDK. It runs on infrastructure that Anthropic operates.

**Where it works.** The Anthropic API is the default. An in-house gateway also works, through a pass-through proxy for the deploy script and the session endpoints, and the variable `ANTHROPIC_API_URL` tells the deploy script where to send requests. GCP Vertex AI, AWS Bedrock, and Microsoft Foundry have no variant of it.

**The AWS route.** According to the repository's deployment guide, Claude Platform on AWS makes Managed Agents available on AWS. It exposes the same `/v1` endpoints and uses AWS authentication, an `anthropic-workspace-id` header, and first-party model ids. The repository's deploy script supplies neither the authentication nor the header, so teams on this route follow the platform guide.

**How the model is named.** Throughout the repository the model is a config string: `model` and `memory_model` for each role, plus `analysis_model` for the merchant. The SDK runtimes copy it into their options, and the manifests set it as `model.id` in `agent.yaml`. Managed Agents takes first-party ids.

**How effort is set.** A bare model id runs at the platform's default effort, so the manifests carry the role's thinking effort as `model.effort`. The Agent SDK counterpart is `options.effort`. In the role config, a `thinking_effort` of `None` switches thinking off, which models older than 4.6 need. The 5.5 models always think, and they run at `low` instead.